The Foundry resource's Azure tenant ID is one of two values needed to link a Claude in Microsoft Foundry deployment, hosted on Anthropic, for user profiles. The second value is the ID of the organization that creates your user profiles, the records that attribute requests to end customers. Send both to your Anthropic account team, who arrange the link for the organization that holds the Foundry resource. Then wait for their confirmation, since requests carrying a profile ID from your Claude API organization return a `400` until the link exists.